Ingrid supervises dispatch at a furniture warehouse. Booking a delivery takes a form, two spreadsheets and several sign-offs whose origins nobody remembers. Orders do ship, but she wants to know what a structured cleanup would involve.

The Claude marketplace plugin What If the Refiner Built This, by Lex from SigmaStudioz, is meant for things that already work. Its listing names five elements:

1. The clunky path is priced in the user's own numbers against the better option.
2. Steps are reduced, with a sensible default and clear feedback.
3. Each old check is kept or dropped on its record.
4. Scattered tools are folded into one.
5. A short trial is run with the real user.

For Ingrid, the third element concerns the sign-offs, the fourth concerns the form and spreadsheets, and the real user in the fifth is her dispatcher.